**Q: We're doing a version upgrade directly on a codebase that other teams keep committing to. What has worked for keeping that under control?**

Anthropic's forward deployed engineers call a same-stack version bump an uplift, and in their September 2026 article "How to prepare for AI-driven code modernization projects" they report three practices they have seen work when an uplift is done in place on a live codebase. First, split the codebase into logical partitions, working from the leaves inward. Second, freeze and modernize one partition at a time. Third, gate CI/CD so that new commits cannot undo a partition once it has been modernized.